**Step 6: Update owner references**

Step 6 of the self-hosted Claude Managed Agents move to Agent Sandbox `v1beta1` on GKE updates owner references, so that deleted sandboxes don't leave volumes and Secrets behind. The loop finds objects whose first owner reference still names `agents.x-k8s.io/v1alpha1`. Run it for each environment's namespace:

```bash
for object in $(kubectl -n cma get pvc,secrets,pods,services -o jsonpath='{range .items[?(@.metadata.ownerReferences[0].apiVersion=="agents.x-k8s.io/v1alpha1")]}{.kind}/{.metadata.name} {end}'); do
  kubectl -n cma patch "$object" --type=json -p '[{"op":"replace","path":"/metadata/ownerReferences/0/apiVersion","value":"agents.x-k8s.io/v1beta1"}]'
done
```